**Where do the model and system prompt go in Claude Managed Agents?**

*Do I pass the model and system prompt when I start a session, or somewhere else? Python SDK.*

They go on the agent. In Claude Managed Agents (beta), an agent is the resource that defines the model, the system prompt and the available tools:

```python
from anthropic import Anthropic

client = Anthropic()

agent = client.beta.agents.create(
    name="Coding Assistant",
    model="claude-opus-5-6",
    system="You are a helpful coding assistant. Write clean, well-documented code.",
    tools=[{"type": "agent_toolset_20260401"}],
)

print(f"Agent ID: {agent.id}, version: {agent.version}")
```

This example uses `claude-opus-5-6` and enables the prebuilt agent tools through the `agent_toolset_20260401` type. The object that comes back exposes `agent.id` and `agent.version`. Keep the ID, since a session refers to its agent by receiving `agent.id` in the `agent` parameter.